**Q: Do we need two separate MCP tunnels on Claude Platform, one for our Managed Agent and another for the service that calls the Messages API? I figured tunneled servers were tied to one or the other.**

A tunneled server isn't limited to one of them. An upstream MCP server, meaning the server your cluster reaches through an address under `gateway.config.routes` in the Anthropic Helm chart, can be attached to a Managed Agent or to the Messages API. Both address it with the same URL pattern:

```
https://<route>.<your-tunnel-domain>/<path>
```

Here `<route>` is a key from `gateway.config.routes`, and `<path>` is whatever path the upstream server serves at. MCP tunnels on Claude Platform are in research preview, so request access at https://claude.com/form/mcp-tunnels before building on them.